**Why would anyone pass `max_retries=10` to `anthropic.Anthropic()`? A teammate copied it into our async-tools agent and it looks excessive.**

It protects work that is already in progress. With async tools on the Claude Messages API, your application answers a slow tool call with `status: "running"` and delivers the real result later, so a build or test run is often underway while you send requests. The Python SDK retries only 2 times by default. A short API overload could use those up, raise an error, and end the loop in the middle of that call. Anthropic's complete Python loop therefore starts with:

```python
import anthropic

client = anthropic.Anthropic(max_retries=10)
```

Ten retries usually take under a minute, or longer if the API says how long to wait. If the last one also fails, the loop still ends.